One team's hour-long session with an escape-room hint bot logged forty reasoning failures, and the owner fears forty bugs. The bot runs on Claude Mythos 5.2, and it reworded a single early message once, when a puzzle was swapped.

That one edit can explain the whole count. Claude Mythos 5.2 has preserved thinking, in which the Claude API checks each replayed `thinking` block's `signature` against the conversation before the block. Editing an earlier turn invalidates every thinking block after it. The same stale block then fails again on each later request that replays it.

A per-request count therefore overstates the damage: the forty log lines describe one broken conversation. The useful record is whether the conversation broke and at which turn. That turn points to the reworded message, which should be replaced by a new message appended at the end.